Where does an MCP server's address go in Claude Managed Agents, and where do its credentials go? The address is part of the agent definition, while the credentials live in a vault and stay out of that definition. Python code supplies the address of the Model Context Protocol server, with a name and the type `"url"`, through the `mcp_servers` parameter of the beta call `client.beta.agents.create`.

```python
servers = [{"type": "url", "name": "my-tools", "url": "https://my-mcp-server.example.com/sse"}]

agent = client.beta.agents.create(
    name="MCP Agent",
    model="claude-opus-5-6",
    mcp_servers=servers,  # no auth here
    tools=[{"type": "mcp_toolset", "mcp_server_name": "my-tools"}],
)
```